A student porting a meeting bot into a container hits two puzzles. She cannot tell how the program gets notified of meeting events, and her server has no sound card, so she doubts audio can work at all.

Both answers appear in the overview of the Zoom Meeting SDK for Linux given by the Zoom plugin's `meeting-sdk/linux` skill. The SDK relies on a GLib event loop for asynchronous event handling, and callbacks such as the one for `MEETING_STATUS_INMEETING` are handled that way. For sound, it integrates with PulseAudio, which supplies virtual audio devices in headless environments, meaning machines run without a GUI.

On Ubuntu, the skill's development dependencies include `libglib2.0-dev` and `pulseaudio`; on CentOS they include `glib2-devel` and `pulseaudio`. For Docker audio problems, the PulseAudio setup part of `references/linux-reference.md` is the place to look.